**Hidden dependencies that a generic map can miss**

A problem set may quietly assume an earlier topic, or class discussion may lean on a concept from a particular week. The teacher knows about such links, and they can make a seemingly movable week unsafe to move. For this reason a teacher should compare the map with personal knowledge of the course before rearranging anything. The labels "locked" and "flexible" in a syllabus dependency graph from Claude are Claude's interpretation, resting on typical textbook sequences and prerequisite reasoning.